'Invalid status' is the error text that the Zoom plugin's RTMS lifecycle document (anthropics/knowledge-work-plugins repository) treats as a sign that the Zoom RTMS SDK is in an invalid state. Its error-handling example, taken from the Arlo sample, puts `client.join(payload)` inside try/catch. When the caught error's message includes that text, the code logs a warning, waits 2000 ms, and calls `handleRTMSStarted(payload)`, the handler for RTMS started events, to try again.

```javascript
try {
  client.join(payload);
} catch (error) {
  if (error.message?.includes('Invalid status')) {
    console.warn('SDK in invalid state, waiting to retry...');

    setTimeout(() => {
      handleRTMSStarted(payload);
    }, 2000);
  }
}
```